**We reach Claude through both Claude Platform on AWS and Amazon Bedrock. For a model older than 4.6, should I expect a date in the ID on each?**

That depends on the platform and, for Bedrock, on the endpoint. For Claude models before the 4.6 generation:

- Claude Platform on AWS lists an ID without the date.
- Amazon Bedrock (`bedrock-mantle`) also lists an ID without the date, and so does Microsoft Foundry.
- Amazon Bedrock (`bedrock-runtime`) includes the date, as in `anthropic.claude-haiku-4-5-20251001-v1:0` for Claude Haiku 4.5, called with an inference profile prefix such as `global.` or `us.`.

A string that is right on `bedrock-runtime` therefore won't match what the other three list. Take the ID from the model table of the platform you're actually calling.